After a long leave, Greta opens Claude Code on a laptop that hasn't been updated since she left. She signs in through claude.ai. Her first prompt fails with "There's an issue with the selected model", so she switches models with `/model`, and every one fails the same way.

That message normally means the configured model name was not recognized or the account lacks access to it. When every model fails on an old version, the login may be the cause. Before Claude Code v2.1.206, an expired claude.ai login that could no longer be refreshed failed every model with this error.

Greta's version is earlier than v2.1.206, so she signs in again from inside the session:

```text
/login
```

This explanation applies only to versions before v2.1.206. On later ones she would look at other causes, such as a stale model ID.